On a Windows desktop, an accountant named Helen finds that her configured Filesystem Server won't load in Claude Desktop. There is an ENOENT error, and the server's logs show a path containing the literal text `${APPDATA}`.

When a Model Context Protocol (MCP) server fails this way on Windows, she may need to put the expanded value of `%APPDATA%` into the server's `env` key. That key goes next to `command` and `args` in `claude_desktop_config.json`, the file listing the servers Claude Desktop starts:

```json
{
  "mcpServers": {
    "filesystem": {
      "command": "npx",
      "args": [
        "-y",
        "@modelcontextprotocol/server-filesystem@2.4.1",
        "C:\\Users\\username\\Desktop",
        "C:\\Users\\username\\Downloads"
      ],
      "env": {
        "APPDATA": "C:\\Users\\username\\AppData\\Roaming"
      }
    }
  }
}
```

Helen substitutes her own username and launches Claude Desktop again. The `npx` command may still fail if npm isn't installed globally, which `npm install -g npm` addresses.